**How long does Claude hold on to OAuth metadata for a tunneled MCP connector? One teammate says 5 minutes, another swears it's a day.**

Both numbers are real, and they cover different cases. When a Claude Enterprise MCP tunnel connector uses a Tunnel OAuth configuration or split metadata, Claude saves two documents together: the MCP server's metadata and the authorization server's metadata.

- If both reads succeed, Claude reads both again at sign-in once the saved copy is more than 5 minutes old.
- If either read fails, Claude can go on using the saved copy for up to 24 hours.

In the failure case, a correction to either document has to wait, including a fix to a field such as `resource`. You can't clear the saved copy to shorten the delay.